**In the Python SDK's `installation_settings.update()`, where does "apply this to everybody" go? I keep wanting to pass the plugin ID first.**

The first positional argument is the target, not the plugin. Pass `"organization"` there to cover the whole organization, and supply `plugin_id` and `installation_preference` by keyword:

```python
import anthropic

client = anthropic.Anthropic()

setting = client.organization.plugins.installation_settings.update(
    "organization",
    plugin_id="plugin_01Hq3vX8kZcN2mB7pR4tY9wL",
    installation_preference="required",
)

print(setting.plugin_id, setting.installation_preference)
```

The object that comes back exposes `plugin_id` and `installation_preference`, so you can log what was set. This call belongs to the Plugins API, which is available only to Claude Enterprise organizations, and it needs an Enterprise Admin API key with `write:plugins`. After it succeeds, the plugin no longer inherits its marketplace's default installation setting.